**Does testing a telemetry destination alter it?**

It does not. Whether the test span is delivered or fails, a telemetry destination in the Claude API keeps the same configuration, the same `state` and the same `delivery_health` after the test as before it. A failed test therefore does not show up as a change in `delivery_health`, and a passing one does not reset it. This holds for the Test a Telemetry Destination operation, the POST to the destination's `/test` path.